Odalys handles IT for an architecture practice that designs fire stations and town halls. A partner wants to connect a government sales research tool to Claude, and before agreeing she asks one thing: what can this tool alter, as opposed to merely look up?

The tool is Civic IQ, from the Claude marketplace, and its listing gives a narrow answer: "Managing your own alerts is the only thing it changes; everything else is read-only." An alert is a saved search for which Civic IQ emails the user new results daily or weekly. Among the listed tools are `create_alert` and `delete_alert`.

All the other work is read-only: searching solicitations, meeting signals, agency contacts, vendor spend, contracts, purchase orders and nearby agencies. Odalys can tell the partner that, according to the listing, changes are confined to the user's own alerts, which are themselves part of Civic IQ's paid plans.